Code that copies Claude structured outputs values into spreadsheet columns in arrival order can put data in the wrong column. An optional property may appear anywhere with most schemas, and a strict tool's input carries no fixed sequence at all. Required properties in JSON outputs are the case that follows the order of the schema's `properties`. Because property ordering varies this way, the code should look each value up by its key.